**`<skill-name>-workspace/` in skill-creator**

`<skill-name>-workspace/` is the directory where the skill-creator skill (anthropics/claude-plugins-official) puts the results of testing a skill. It is a sibling of the skill directory. Inside it, results are organized by iteration, in folders such as `iteration-1/` and `iteration-2/`, and within each iteration every test case gets its own directory, such as `eval-0/` or `eval-1/`. Claude is told not to create all of this upfront and to make directories as it goes.